Not every Claude Managed Agents session has to be started by a person or by your application code. An agent can start sessions by itself at times set by a cron schedule, so a nightly task, for instance, begins without someone triggering it. The feature that runs an agent on a cron schedule in this way is scheduled deployments.